SEP-2243 (created 2026-02-04) mirrors Model Context Protocol request fields into HTTP headers on the Streamable HTTP transport and sets no header size limit of its own. It points out that common HTTP infrastructure does impose limits, and that they vary widely. The range runs from 4–8 KB on some servers, for example Apache at about 8190 bytes, to 128 KB on others, for example Cloudflare. These figures are the ones given in the Final SEP, which is preserved as a historical record and does not reflect later protocol changes.